**`stop_reason: refusal`**

A `stop_reason` of `refusal` in a Claude API response means that Claude declined to reply. It can come back on a structured outputs request, one that sends a JSON schema in `output_config`, so an app checks for it before using any JSON. The recommended handling is to have a person deal with the request. In an apartment repair app, for example, the tenant's original message would go to the building's manager instead of triggering a worker visit.